**Is there a Dun & Bradstreet plugin I can add to Claude? I've heard there's something for risk work but don't know what it's called.**

Yes. It is called D&B Risk Analytics, and Dun & Bradstreet's listing for it appears in the Claude marketplace at claude.com/marketplace/plugins/dnb-risk-analytics. The page carries an "Add to Claude" button for adding the plugin. Its tagline reads "Execute risk workflows powered by the D&B Commercial Graph™", the Commercial Graph being the source of the relationship-aware business context that Dun & Bradstreet says the plugin's workflows use. The listing also names the 24 tools that come with D&B Risk Analytics.